Three questions deserve answers ahead of any acceptance. What will change once the company has access? What might block the feature for the organization used internally? And if customers send protected health information (PHI), how will that traffic be split from the rest? The last applies only where PHI is present. A company works through them first, then accepts the Enterprise Frontier Safeguards (EFS) terms that open the Claude Platform setup for offering EFS to customers.